**Which MCP types identify requests, track progress and hold arbitrary JSON**

When an implementation of the Model Context Protocol (MCP) 2026-07-28 needs a unique identifier for a JSON-RPC request, it may use either a string or a number, and the schema calls that type `RequestId`. Linking progress notifications back to the request they report on takes a token that is likewise a string or a number, named `ProgressToken`. A value that can be a string, number, boolean, null, object (`JSONObject`) or array (`JSONArray`) falls under a broader type, which the schema names `JSONValue`.